Placement of `httpx2.alias_httpx()`, the call that makes `httpx` resolve to the fork `httpx2` used by `anthropic` Python SDK 1.x, depends on the tool it supports. For instrumentation it sits at the top of the application entry point. For tests it sits in an early pytest plugin, so that it executes before `respx`, `pytest-httpx` and the test modules load. Substituting a `*-httpx2` instrumentation package is not the remedy; verify that any such name is a real, populated release before depending on it.

```python
# entry point, or tests/_alias_httpx.py loaded with "-p tests._alias_httpx"
import httpx2

httpx2.alias_httpx()
```